**How do I point Anthropic's orchestration mode example at my own repo?**

Start it from inside that repo. The example, a multiagent fan-out loop on the Claude API, runs the model's bash commands locally in whichever directory you launched it from. In Python, the working directory is set this way:

```python
WORK_DIR = os.getcwd()
```

One exception applies. If the `DOC_TEST_MODE` environment variable is set, bash works in a small throwaway fixture directory instead, and that directory is deleted when the program exits. The variable is meant for an automated harness that checks that the file compiles and finishes quickly. Leave it unset for your own runs, or the commands will start in the fixture directory and not in your project.